**How an MCP client reads one resource**

To read the resource at a particular URI, a Model Context Protocol (MCP) client sends the server a JSON-RPC request. Under the 2026-07-28 schema, the message sets `jsonrpc` to `"2.0"`, carries an `id`, and always includes `params` shaped as `ReadResourceRequestParams`, which is where the URI goes. The direction is from client to server. The method string that selects this operation is `"resources/read"`, and the schema's type name for the full message is `ReadResourceRequest`.